`CLAUDE_AUTOCOMPACT_PCT_OVERRIDE` had its reach narrowed for Anthropic-hosted cloud sessions in Claude Code 2.1.323 (November 12, 2026). In those sessions the variable stopped applying to auto-memory extraction. In some of them it also stopped applying to the `/btw` command. The main conversation was left unchanged and still follows the variable.